A developer arranging the files of a Zoom Video SDK for Windows project keeps DLLs, headers and libraries in three separate places: `SDK/bin/`, `SDK/h/` and `SDK/lib/`, in that order. The application's own files, such as `YourProject.cpp`, `YourProject.vcxproj` and `config.json`, sit at the top level next to the `SDK/` folder. This arrangement is the expected structure given by the Windows build errors guide, which belongs to the Video SDK skill of the partner-built Zoom plugin in the anthropics/knowledge-work-plugins repository on GitHub.